**The implement, review, fix loop**

Implement, review, and fix is the multi-agent loop architecture that Anthropic's process for code migrations with Claude Code runs from step 3 (translate everything) through the remaining steps. Within the loop, implementer work can be offloaded to smaller models while reviewers stay on larger ones. Mike Krieger's Python-to-TypeScript port is the example given in the July 16, 2026 article: he used Claude Sonnet when he fanned out 12 subagents for the main migration.